**Q: `caller.tool_id`: whose ID is that?**

Seeing a `caller` field on `tool_use` blocks. I guessed `tool_id` identifies my tool.

**A:** It identifies the code execution call instead. In programmatic tool calling on the Claude API, Claude's code in the code execution container invokes your tool, and the response shows the request as a `tool_use` block:

```json
{
  "type": "tool_use",
  "id": "toolu_abc123",
  "name": "query_database",
  "input": { "sql": "<sql>" },
  "caller": {
    "type": "code_execution_20260120",
    "tool_id": "srvtoolu_xyz789"
  }
}
```

Your tool is given by `name`, its arguments by `input`, and this particular call by `id`. Inside `caller`, `type` names the code execution version, while `tool_id` matches the `id` of the `server_tool_use` block whose code made the request. Programmatic calls need tool version `code_execution_20260120` or later.